**Questions and Answers: Attending Code w/ Claude 2026 Tokyo**

*What languages were used?*
Most sessions at Code w/ Claude 2026 Tokyo were delivered in English. Some were given in Japanese, and the agenda flagged these with the note "presented in Japanese." Two Founder stage examples were "The last mile is the spec," from Hitoshi Tsuyuki and Sumiki Hori of Tsukumo Labs Inc., and "Code less, query more with sub-agents and data," from Kenta Yamamoto of primeNumber Inc.

*Could someone follow a talk in the other language?*
Yes. Simultaneous interpretation was provided live, from English to Japanese and from Japanese to English, throughout the event.

*Were office hours also held in Japanese?*
Office hours took place in English. They ran all day and required attendees to sign up beforehand.

*Did demos need a booking?*
They did not. Demos were also available all day, and attendees were invited to stop by between sessions.

*How was the rest of the program arranged?*
Talks were split between a Founder stage and a Builder stage, and the afternoon included a workshop by Anthropic's Karan Sampath on decomposing an agent that had outgrown its prompt.

*Who spoke about Bun?*
Bun's creator, Jarred Sumner, gave the session on rewriting Bun in Rust. He covered both the motivation for the rewrite and the method, which relied on dynamic workflows in Claude Code.